A freelance consultant hesitates to link his email and cloud files to an AI assistant because he might wipe a document or send a message by mistake. Betty Woods, Scaled Success Lead for Global Programs at Miro, told Anthropic she had the same fear with Claude Cowork. Early on she was afraid to connect her Google Drive or Gmail, worried about accidentally deleting something or sending an email she didn't mean to. That fear delayed some workflows she could have built sooner. Once she took the time to read how the permissions were structured, she said, her concerns completely vanished. Woods described the permissions this way: "You pick which folders and tools Claude can reach, and it can't touch anything outside that." Her advice was not to let a lack of control paralyze you.